For each customer, a wine-club sommelier bot's database saves a pointer to the latest reply and a backup of all messages. A conversation has just been restarted from a summary, and both records need updating.

The bot uses message threads, append-only conversations stored by the API, with threshold compaction (beta headers `message-threads-2026-08-12` and `compact-2026-01-12`; Claude API, Claude Platform on AWS, Claude in Microsoft Foundry). After the create request that starts the new thread, save the `id` of its first response and continue from it. The `id` of the response that delivered the `compaction` block is useless: it was never stored and yields a 404.

The backup now begins at the `assistant` message containing the `compaction` block. If a continue request later returns a 404, replay from that message. Keep sending the `compact_20260112` edit, since requests containing the block return a 400 without it.